**Making sure the token is the credential that gets sent**

Exporting an `org:admin` access token as `ANTHROPIC_AUTH_TOKEN` is only half of the environment setup for Enterprise Frontier Safeguards (EFS, beta) customer-owned storage calls made with an Anthropic SDK. Given two credentials, the SDK picks the API key, so the token the Admin API requests depend on never goes out. For the token to be used, the competing variable has to be absent, and that variable is `ANTHROPIC_API_KEY`.